A logistics company runs Claude API calls from two back ends: a Java service that drafts customs paperwork and a Go service that summarizes driver reports. The shared log records only a count of declined requests, so nobody can say which prompt or model is responsible.

Two values, recorded for every refusal, supply that picture: the refusal category in `stop_details.category`, and `model`. Together they show which prompts and models produce refusals. The category's spelling depends on the SDK language:

| Language | Category field |
|---|---|
| Java, PHP | `stopDetails.category` |
| C#, Go | `StopDetails.Category` |

The Java service thus logs `stopDetails.category`, and the Go service logs `StopDetails.Category`. The logger should accept `null`, because a refusal that maps to no named category has `null` there.